Forwarding a "P0 - Critical" or "P1 - High" bug in the email-agent demo of anthropics/claude-agent-sdk-demos produces a "high" priority notification for the user, while "P2 - Medium" and "P3 - Low" bugs produce a "normal" one. The wording, "Bug report forwarded to engineering team", and the type, "success", stay the same at all four levels. A `startsWith` check in the TypeScript handler of the one-click action `forward_bugs_to_engineering` chooses the level and hands it to `context.notify`.

```typescript
context.notify(`Bug report forwarded to engineering team`, {
  type: "success",
  priority: priority.startsWith("P0") || priority.startsWith("P1") ? "high" : "normal"
});
```